**Briefing: Anthropic's introductory webinar for legal teams**

Anthropic offers an on-demand webinar titled "How legal teams can get started with Claude." It runs 45 minutes, and its presenter is Robert Mahari, Head of Claude for Legal at Anthropic. The session shows how Claude supports legal work across a range that extends from contract review to research and drafting.

The webinar covers three topics.

The first is where Claude fits in legal work. Viewers see Claude take the first pass on contract review, on research and on drafting, and it does so from systems that legal teams already use.

Ready-made legal artifacts are the second topic. In this webinar, an artifact is an interactive tool built for one specific task, and playbook review and a citation check are the examples given. A user begins by trying the example built into the artifact, then adds their own documents and shares it with colleagues.

The third topic is how Claude works in Word and Outlook. Here the demonstration follows a sequence across the two applications: counterparty paper is reviewed in Word with tracked changes, and the reply is then drafted in Outlook.

These topics line up with Anthropic's description of the session, which says that ready-to-use artifacts get a team started quickly and that Claude works in tools teams already use, with Word and Outlook named as examples.